If an agent in a self-hosted Claude Managed Agents session tries to save a file beside the memory store directories instead of inside one, the outcome depends on the tool. The worker's file tools reject the write. A shell command's output at such a location is simply never synced to a store. Both behaviors apply to the area under `/mnt/memory/` that lies outside every store's directory, which should not be treated as scratch space. Self-hosted memory stores are in beta.